**Comparing models, hyperparameters and prompts automatically**

A team that wants to know which model, hyperparameter setting or prompt performs best can put the candidates into an automated test suite and compare them directly. The recorded example in the Claude Cookbook's July 2024 Retrieval Augmented Generation (RAG) guide set Claude 3 Haiku against Claude 3.5 Sonnet in this way. The toolkit that the guide chose for this deeper RAG evaluation is Promptfoo, which is open source and built for evaluating LLMs.